**When a trusted device gets a new key**

A trusted device, which a user can rely on to confirm their identity for sensitive actions, has an identity-verification credential that can be rotated to a new key. The Claude Compliance API reports that rotation in its activity feed at `GET /v1/compliance/activities`. The affected device is given by an identifier such as "tdev_..." in the `trusted_device_id` field, and the activity's type is `trusted_device_credential_rotated`.